**Showing a picture with a photo credit in a Zoom Team Chat message**

Displaying an Unsplash photo in a Zoom chatbot reply takes four values from the image data: `imageData.urls.regular` becomes `img_url`, `imageData.links.html` becomes `resource_url`, `imageData.description` becomes `information.title.text`, and the user's name goes into `information.description.text`:

```javascript
"information": {
  "title": { "text": imageData.description },
  "description": { "text": `Photo by ${imageData.user.name}` }
}
```

All of these go into one item in `content.body`, and the message header `content.head.text` reads "Image Results". The item is declared with `"type": "attachments"`, and the Zoom plugin's Team Chat samples reference presents it as the image display pattern of the unsplash-chatbot sample.